`attributed_list_price`, returned by the Claude API's beta Get Project Usage endpoint (`GET /v1/organizations/analytics/projects`; Claude Enterprise, `read:analytics` scope), is the list-price or rate-card value of the requests that sessions made in a project. It is a decimal string in the minor unit of `currency`, undiscounted, and does not tie to billed spend. Like `estimated_overage_spend`, it is null when spend reporting is not enabled or spend data is temporarily unavailable. The companion `currency` field is an uppercase ISO-4217 code: always "USD" when either amount is populated, null when both are null.